A pull request for a dental supply shop's log checker compares the first line of the signed statement with a value from another API response and calls the match proof of ownership. The reviewer notices that both sides of the comparison come from the server being checked.

In the Access Transparency transparency log (beta, Compliance API), two checks answer two questions. A valid signature by a key in Anthropic's published key fingerprints proves that the checkpoint came from Anthropic's transparency log service. The origin line inside the signed body is what binds it to one organization. The `origin` field of `GET /v1/compliance/transparency_log/keys` is informational and is never the value to compare against. Take the organization UUID from the Organization page of the Claude Console and build the string yourself, as in this Python:

```python
expected_origin = f"axt.anthropic.com/{organization_uuid}"
if checkpoint_text.split("\n")[0] != expected_origin:
    raise ValueError("checkpoint is not for this organization")
```